"What exactly will arrive at my token endpoint?" asks the developer of a museum's collections system, who has been told that cataloging agents will soon request access there. The agents belong to a self-hosted Claude Managed Agents deployment, and what they send is a workload authorization grant, a signed credential that the deployment trades for an access token.

The grant is a JSON Web Token (JWT). It comes under the JWT bearer grant type defined in RFC 7523, so that is the grant type her OAuth authorization server has to support. Two parameters travel with it: `resource`, which names the MCP server to be called, and `scope`, which says what access is requested. When `scope` is absent, her server's default applies. The JWT's `typ` follows the Workload Authorization Grant draft specification, and the header value to expect is `oauth-wag+jwt`.